Forty interns join a mapping startup each summer, and its AWS administrator has a finished Deny policy against long-lived keys for Claude on Amazon Bedrock. What remains is deciding where to attach it so that keys made next month are covered too.

For long-term bearer tokens (Amazon Bedrock API keys), the attachment point sets the reach. On one IAM user, the policy blocks only that user's tokens. The Amazon Bedrock console creates a fresh IAM user for every long-term token, so any token generated there afterwards escapes a per-user attachment.

The account-wide option is a service control policy (SCP) attached to the member account in AWS Organizations. It blocks the long-term tokens of all IAM users in that account, including users created later. Interns may still be able to generate long-term tokens, because the policy restricts their use and not their creation.